An outdoor-gear retailer tags thousands of customer reviews each night with Claude Haiku 4.5, sending the same long tagging guide every time. The developer has budgeted at base rates, $1 per million input tokens and $5 per million output tokens, and wonders whether cheaper rates exist.

Two do, and both appear in the full Claude price list at https://platform.claude.com/docs/en/about-claude/pricing, which includes batch discounts and prompt caching rates.

For Claude Haiku 4.5, requests sent through the Batch API are discounted 50% on input and on output. With prompt caching, reading cached input (a cache read) costs $0.10 per million tokens, while writing to the cache costs $1.25 for the 5m option or $2 for the 1h option.

The $0.10 figure belongs to Claude Haiku 4.5. Cache read prices differ by model, so a model change means checking the list again.